An admin console for a supply-forecasting product needs an on/off toggle per client for the arrangement that keeps retained Claude prompts and responses in customer-controlled storage. The developer expects to find one command for joining and another for leaving.

For Enterprise Frontier Safeguards (EFS) on Amazon Bedrock, a single command does both, and it acts on one end customer's Bedrock project:

```bash
aws bedrock put-trusted-access-program-project-enrollment \
  --program-identifier anthropic-efs \
  --project-identifier "$PROJECT_ID" \
  --opt-in enabled \
  --region us-east-1
```

With `--opt-in enabled`, the project is enrolled in EFS. The same command with `--opt-in disabled` turns EFS off for that project. The off position needs care: once enrollment is disabled, requests that still name the project can fail with a 400 error. The toggle should first switch that client's requests to go out without a project, and only then run the command with `disabled`.